**Exercise: find the faults in this metadata setup**

A company prepares for workload authorization grants, the signed JWTs that a self-hosted Claude Managed Agents deployment trades for access tokens. Its OAuth authorization server has the issuer URL `https://auth.example.com` and sits on a private address. Agents will call an MCP server at `https://mcp.example.com/mcp`.

The draft setup:

- The authorization server's OpenID Connect metadata address redirects to a second address.
- Its `token_endpoint` is `https://tokens.example.com/token?v=2`, also on a private address.
- `grant_types_supported` omits the JWT bearer grant type.
- The MCP server's RFC 9728 metadata reads:

```json
{
  "resource": "https://mcp.example.com",
  "authorization_servers": ["https://auth.example.com/"]
}
```

**Answers**

1. Neither metadata document may redirect. The authorization server serves RFC 8414 or OpenID Connect metadata. The MCP server serves RFC 9728 metadata at the well-known address and at any `resource_metadata` address in its `401`.
2. The token endpoint must be `https` with no query, so `?v=2` goes.
3. A token endpoint on a private address has to share the issuer URL's host, here `auth.example.com`.
4. The JWT bearer grant type (RFC 7523) belongs in `grant_types_supported`, alongside the exact `issuer`.
5. `resource` must be the URL that agents call, `https://mcp.example.com/mcp`.
6. `authorization_servers` needs the exact issuer URL, and the trailing slash is not part of it.

**After the fixes,** the administrator gives the deployment's operator the exact issuer URL, the token endpoint, the scope names, and the client ID if one exists. The administrator also states whether any service on those ports or the MCP server's ports, an admin API for example, trusts the deployment's network.